**Where a telemetry destination's last error and last success are read**

Code that looks up the most recent error or the most recent success of a beta telemetry destination reads `last_error`, `last_error_at` and `last_success_at`. Since Anthropic Python SDK 2.22.0 (2026-12-16), these values no longer appear directly under `delivery_health` and must be read one level deeper. That nested field, `delivery_health.traces`, first became available on beta telemetry destinations in version 2.20.0, released on 2026-12-10.